`input_tokens`, `cache_creation_input_tokens` and `cache_read_input_tokens` are fields of the `usage` object in a Claude Messages API response, and their sum is the request's total input tokens. `cache_creation_input_tokens` counts tokens used to create the cache entry, and `cache_read_input_tokens` counts tokens read from the cache. The two cache fields can be null. In this example the total is 2,350:

```json
{
  "usage": {
    "input_tokens": 50,
    "cache_creation_input_tokens": 300,
    "cache_read_input_tokens": 2000
  }
}
```